**Reading Slack IDs from the browser address**

A Slack channel opened in a browser has an address such as `https://app.slack.com/client/T01ABCD2EFG/C05HJKL6MNP`, with two IDs at the end. The first one should begin with `T`. When it begins with `E` instead, reopen Slack through the workspace's own URL, where the `T` ID appears. Those two values are what the Claude Tag API expects as `workspace_id` and `channel_id` when your system sets up the channel for Claude. Claude Enterprise organizations can use this API, which is in beta.

```json
{"slack": {"workspace_id": "T01ABCD2EFG", "channel_id": "C05HJKL6MNP"}}
```